**Answering "what can I configure?" for TRES Finance**

Two situations call for a look at the TRES schema before anything else: a user asking "what can I configure?", and a need to verify a field name or enum values. In both, Claude is instructed to call the `introspect` tool of the TRES MCP, which discovers fields and types dynamically, instead of trusting a hardcoded list. One such call is:

```
introspect("PlatformSettingsObjectType")
```

The instruction belongs to `tres-settings-management`, a skill in the TRES Finance plugin for Claude Code.